An airline catering planner was prototyped against a test server that accepted anyone. The production Model Context Protocol (MCP) server for galley loading plans expects a login header, and the developer's TypeScript code has nowhere obvious to put it.

When an MCP server is wrapped as custom tools for a Claude Managed Agents (beta) self-hosted sandbox, the developer's own code is the MCP client, so credentials belong in the option handed to the MCP transport. For this TypeScript project, that option is `requestInit`. Other languages name it differently:

| Language | Option to configure |
| --- | --- |
| Python | `http_client` |
| Go | `HTTPClient` |
| C# | `AdditionalHeaders` |
| Java | `.customizeRequest()` |
| PHP, Ruby | `headers` |
| Rust | `.custom_headers()` |

A transport opened with only a URL, such as Python's `streamable_http_client(MCP_SERVER_URL)`, connects without authentication.